**Q: Our old Claude Desktop profile uses `disableDeploymentModeChooser`. I heard it was replaced by `deploymentMode`. Is the old key dead now?**

No. Versions before Claude Desktop 4.16336.0 read `disableDeploymentModeChooser`, and later versions still read it, so an existing profile works as before. On a device without a bootstrap server, setting it to `true` in a managed source does what `deploymentMode` set to `3p` does: the app uses the managed third-party connection and doesn't offer **Or sign in with Claude.ai**. The exception is when `deploymentMode` is `1p`.

Devices with a bootstrap server differ, because the server's response replaces the profile's `disableDeploymentModeChooser`. To restrict such a device, set `deploymentMode` to `3p` in the profile, which requires 4.16336.0 or later.